A market access specialist working on a new gout drug asks how seriously to treat allopurinol, an older generic that patients usually try first.

The answer in the asset-comps skill (Anthropic's anthropics/life-sciences repository) depends on mechanism. Older generics tried before newer drugs, such as allopurinol in gout or modafinil in narcolepsy, stay at threat Level 2 unless they share the target or mechanism of the subject asset, the drug being analyzed. If they do, they are Level 1 as target-specific standard of care (SOC). Allopurinol is Level 1 for a new xanthine oxidase inhibitor.

Level 2 means important context and moderate research. It covers Phase II programs, adjacent mechanism programs at Phase II or later, and baseline SOC therapies: treatments the subject asset would be added to or used after, such as methotrexate in rheumatoid arthritis, and approved drugs now little used.